`Authorization: Bearer <credential>` is the header your proxy attaches when an app uses the `.proxied` auth mode of Claude for Foundation Models, the beta Swift package that brings Claude to Apple's Foundation Models framework on the OS 27 betas. The credential is either a Workload Identity Federation access token or a Developer API key, and it is added on the server. What arrives from the app is a standard Messages API request, and the proxy forwards it to `https://api.anthropic.com`.